**If I ship a connector switched off by default in Claude Desktop on 3P, that stops people from using it, right?**

It doesn't. The `defaultState` field on a `managedMcpServers` entry takes `on` or `off` and decides only whether the connector starts on or off for each person. Leaving it unset means `on`.

```json
"defaultState": "off"
```

This is a starting point and not a restriction: every user can still turn the connector on. When the goal is to withhold a connector, either remove its entry or block its tools with `toolPolicy`. Use `defaultState` for connectors that should be available but that people switch on themselves.